Send mode of the `cease-desist` skill, invoked as `/ip-legal:cease-desist --send` in the IP Counsel plugin of `anthropics/claude-for-legal`, follows a fixed sequence. Claude identifies the right being asserted, the conduct, the relationship and the demand, calibrates the letter to the user's enforcement posture, drafts it, and runs a pre-delivery gate. The skill calls this checkpoint the "loud gate". It runs before any final draft is written to disk, and the instruction about it is "Do not skip it."